Which Python types fit the parts of a feedback label? In Claude Platform's structured outputs example, where Claude's reply has to match a schema, the confidence score is a `float`, the tags are a `list[str]` because there can be several, and the category and the sentiment are each a `str`. The example collects these declarations in a Pydantic `BaseModel` subclass and names it `Classification`.

```python
from pydantic import BaseModel


class Classification(BaseModel):
    category: str      # str
    confidence: float  # float
    tags: list[str]    # list of str
    sentiment: str     # str
```